# How to poll for recently active local sessions

A job that refreshes a copy of local sessions from the Claude Compliance API does not need to reread everything on each pass. The endpoint `GET /v1/compliance/apps/sessions/local` has a filter designed for polling.

1. Record the time of each pass.
2. On the next pass, send that time as `updated_at.gte`. The filter keeps sessions whose last inference call happened at or after the given moment. The value is an RFC 3339 timestamp and must include a UTC offset. No other `updated_at` comparison exists on this endpoint.
3. Follow the cursor. Copy `next_page` from the response into the `page` query parameter, and stop when `next_page` is null. Cursors start with `page_`, run forward only, and should be passed back unparsed because their format may change without notice.

```bash
curl -G https://api.anthropic.com/v1/compliance/apps/sessions/local \
    --data-urlencode 'updated_at.gte=2026-07-09T14:00:00+00:00' \
    -H 'anthropic-version: 2026-10-21' \
    -H "Authorization: Bearer $ANTHROPIC_COMPLIANCE_API_KEY"
```

The filter changes which sessions come back and leaves ordering and pagination alone. Results remain sorted by `created_at` descending, with a fixed server-side order for ties, so the most recently active session can sit on any page. A session that becomes active later can only enter the result, never leave it. The filter also combines with the `created_at` filters.

Read the listed `updated_at` as a lower bound. If a session is still active at a page boundary, or at the upper end of a `created_at` window, the list can briefly show a time earlier than its true last activity. To get the exact latest retained call, retrieve the session or its messages. The exception is a session marked `truncated` (more than 100,000 inference calls), whose `updated_at` remains a lower bound.